**Re-launching the runner fixes two failures**

Re-launching means issuing the identical eval runner command again in `/claude-api hillclimb`. It is the recovery when the background runner was stopped at its time limit, and also when the round's `vN/results.jsonl` holds fewer rows than expected. Resume is idempotent at (case, rep), a pair that identifies one repetition of one eval case, so the second launch continues from the point where the first one ended. The evaluation of the Claude-powered app does not restart from the beginning.